**A new Workspace as the route to External Storage for safeguards data**

Suppose an existing Claude API Workspace cannot be switched so that the data retained by Anthropic's safeguards systems goes to the organization's External Storage. The fix is a fresh Workspace that names the External Storage from the start. In the beta Create Workspace request, sent with the `efs-2026-10-01` beta header value, that means giving `type: "external"` and the `external_storage_id` in `inference_data_privacy.safeguards_storage`.